**Using skill-creator on claude.ai**

On claude.ai, `skill-creator` is the Anthropic skill that evaluates a custom skill you have written, running it on test prompts you agree on and showing the results. Using it takes two steps. First, open your skills at claude.ai/customize/skills/yours and make sure `skill-creator` is turned on. Second, ask Claude to evaluate your skill.